`message_start`, the first event of a Claude API stream, names the fallback model from the outset in two cases under server-side fallback. One is a refusal that came before any output. The other is a request to which sticky routing applies. Server-side fallback is the beta feature (header `server-side-fallback-2026-07-01`) that retries a refused request on another model, called the fallback model, inside the same API call. An app should therefore read the model from this event and be ready for it to name either model.